**How quickly do keep-alive costs climb as the gap between turns grows?**

Modestly at first, then steeply. Keep-alive requests are small requests sent during a pause to refresh the 5-minute prompt cache. Anthropic measured them on Claude Sonnet 5.5 on September 24, 2026, with a pause before every turn of a triage job, and compared each run's keep-alive session with the same run's 1-hour-cache session:

- 6-minute pauses: from about equal to 10% more.
- 20-minute pauses: from about equal to 16% more.
- 45-minute pauses: 64% to 80% more.

The samples are small. Each figure rests on three sessions, and the 6-minute range on only two, because one run was left out after some of its keep-alive requests timed out.